A company that buys Claude API access from you, for example through your gateway, needs a `uprof_` ID before its traffic can be attributed to it. Resold access has to be declared explicitly with `access_type="passthrough"`, whereas a customer of your own product is covered by the `application` default with no such argument. In the Python SDK, the method that creates this user profile is `client.user_profiles.create`:

```python
client = anthropic.Anthropic()

new_profile = client.user_profiles.create(
    access_type="passthrough",
    external_user_details={"reference_id": "cust-8f2a1c", "country": "US"},
)

profile_id = new_profile.id
```

The `id` attribute of the result holds the ID.